**Q: Twelve of my translation requests failed in a Claude batch, and none of them shows `invalid_request_error`. Do I have to rewrite those prompts before trying again?**

No rewrite is called for. In the Message Batches API, an `"errored"` result whose error type is anything other than `"invalid_request_error"` is treated as a server error, and it is safe to retry. The fix-first rule applies to `"invalid_request_error"`, which marks a validation failure. In the Anthropic Python SDK you can collect the retryable IDs like this:

```python
retry_ids = []
for result in client.messages.batches.results(message_batch.id):
    if result.result.type == "errored":
        if result.result.error.error.type != "invalid_request_error":
            retry_ids.append(result.custom_id)
```

Your twelve translation requests would land in `retry_ids` and can be sent again.